**We're planning a two-month data cleanup project in a single Claude Managed Agents session. Anything to watch for with the intermediate files?**

Yes: the project will outlast the sandbox. Claude Managed Agents (beta) preserves sandbox state, meaning files, installed tools and so on, for only 30 days after the sandbox is created. Working in the session every day doesn't move that deadline. Afterward the state can't be recovered, and resuming the session gives the agent a fresh sandbox.

Since your workflow depends on what's in the sandbox, have the agent write the important artifacts, such as cleaned datasets and the scripts that produced them, to outputs before the 30-day window ends. The conversation history isn't at risk, because it stays until you delete the session.